**Continuing when organization policy blocks a request**

An error saying that your organization's policy stopped a request does not have to end the work in Claude Code. From version 2.1.325, released November 13, 2026, the error came with an extra line telling you how to go on. It names two commands: `/clear`, or else `/rewind` followed by an edit to the message.